On her filtered office workstation, Hana starts the guided setup for a Claude Code self-hosted environment (public beta, Team and Enterprise plans; it runs cloud sessions on runners inside your network). A browser opens for sign-in, but the page never finishes loading.

The guided setup uses interactive `claude auth login`, which signs in through `claude.ai`, `claude.com` and `platform.claude.com`. Hana has a claude.ai account, so the browser she signs in with also loads scripts from `assets-proxy.anthropic.com` and browser checks from these hosts:

```
hcaptcha.com
*.hcaptcha.com
captcha.claudeusercontent.com
challenges.cloudflare.com
```

She compares the workstation's filter against all of them and asks for the missing ones. The login is a host-side flow, so it belongs on a machine whose egress allows these hosts, without widening the egress of the session containers.